`/emails/mailboxes/{email}/settings/vacation` is the Zoom Mail API path for a mailbox's vacation response setting. The Mail reference of the Zoom plugin for Claude lists two operations on it, which together make up the Settings tag. GET reads the setting and PUT updates it.

```
GET /emails/mailboxes/{email}/settings/vacation   get_mail_vacation_response_setting
PUT /emails/mailboxes/{email}/settings/vacation   update_mailbox_vacation_response_setting
```